Handling `view`, the read command of Claude's text editor tool, falls to the developer's application. It extracts the file or directory path from Claude's tool use request, then reads the file or lists the directory. When the tool configuration includes `max_characters` (compatible only with `text_editor_20250728` and later), the application itself truncates the file contents to that length. It then continues the Messages API conversation with a new `user` message that contains a `tool_result` content block holding the output.